A network engineer trimming an outbound allowlist asks whether removing two Anthropic website domains would break the coding sessions her developers depend on. The domains are `code.claude.com` and `claude.com`, and the sessions run in a Claude Code self-hosted environment, a public beta on Team and Enterprise plans that executes cloud sessions on runners inside the company network.

Both hosts, on port 443, serve documentation lookups by the built-in claude-code-guide agent and pre-approved WebFetch requests during sessions. Blocking them for runner and session traffic only affects documentation lookups. She can therefore allow them if developers want Claude to look up documentation mid-session, or leave them out and accept losing those lookups. Interactive `claude auth login` also signs in through `claude.com`, but that is a host-side flow to run from a host whose egress allows it.